A marketing analyst has started using the task-oriented side of the Claude desktop app and feels underwhelmed. He types "What should go in a campaign recap?", reads the reply, asks a follow-up and then builds the recap himself, exactly as he always has.

He is showing the common first instinct of people who come to Claude Cowork from Chat, Claude's turn-by-turn dialogue mode: type a question, see what comes back, follow up and iterate. That pattern works in Cowork too. However, Cowork is the mode for delegating, and users get the most out of it on work they would normally do themselves, not work they would normally ask about.

The fix is to hand over the recap itself. He points Cowork at the folder of campaign files and describes the finished recap. Claude plans the steps, does the work and saves the file to the folder.